Two participants were admitted to hospital in the same week: one for an overnight stay the study had planned, the other unexpectedly with chest pain. A trial monitor must decide which admission belongs in the gravest category of event. Subsection 8.3.2 of Anthropic's clinical-trial-protocol skill, in the life-sciences repository, defines a serious adverse event (SAE) per 21 CFR 312.32 for drugs or 21 CFR 812.3(s) for devices. Any one of six criteria is enough: death, life-threatening, new or prolonged hospitalization, persistent or significant disability, congenital anomaly or birth defect, or an important medical event requiring intervention. Planned protocol hospitalizations, elective procedures and social admissions are excluded. The chest-pain admission is a new hospitalization and so an SAE, while the planned stay falls under the exclusions.